**Our team uses `bedrock-runtime` and another team uses Google Cloud. Is either stuck on a beta of Claude's structured outputs?**

Neither is. Structured outputs, the feature set that makes Claude's responses follow a schema, have stable status on all seven supported platforms:

- Claude API
- Claude Platform on AWS
- Amazon Bedrock
- Amazon Bedrock (bedrock-runtime)
- Claude Models on Google Cloud (Anthropic managed)
- Claude Models on Google Cloud (Google managed)
- Microsoft Foundry

Your team is covered by the Amazon Bedrock (bedrock-runtime) entry. The Google Cloud team is covered whichever form it runs, since the Anthropic managed and Google managed variants are both stable.